Marcus is an operations engineer about to deploy a weather-chart server that displays its results inside chat conversations. He wants to keep heavy or abusive traffic from overwhelming it, and he asks where the build guidance deals with that.

His team used the `build-mcp-app` skill from the `mcp-server-dev` plugin in anthropics/claude-plugins-official. The skill is for MCP apps, meaning standard MCP servers that also serve interactive UI resources. Its file on this subject is `references/abuse-protection.md`, which covers four topics:

- Anthropic egress CIDRs, the IP address ranges for Anthropic's outbound traffic
- tiered rate limiting
- the `trust proxy` setting
- response caching

The plugin keeps material like this in reference files because it doesn't fit in a skill's main instructions, so Marcus opens `abuse-protection.md` in the skill's `references/` folder rather than searching `SKILL.md` for it.